Download Skill Version Content, the beta endpoint that returns a Claude skill version as a zip archive, has curl examples for four platforms, each with its own host and authentication. The Claude API (`api.anthropic.com`) takes a Bearer API key. Claude Platform on AWS (`aws-external-anthropic.$AWS_REGION.api.aws`) uses AWS SigV4 signing. Google Cloud, Anthropic managed (`claude.googleapis.com`), takes a Bearer gcloud access token. Microsoft Foundry (`$ANTHROPIC_FOUNDRY_RESOURCE.services.ai.azure.com`) uses an `api-key` header.